**Should I start over? Our cloud account has been sitting at "Taking longer than expected" in Anthropic's Verification Portal, and I assume that means the link never went through. Earlier it said "In progress".**

The link did go through. Both of those statuses belong to an account that is already linked, and they describe a follow-up step in which Anthropic shares your existing user profiles with the account.

**In progress** means that the sharing is still running, and all you need to do is wait. **Taking longer than expected** means that the sharing has stalled. You can check the status by opening the account from the **Linked accounts** page. If it stays at **Taking longer than expected**, contact your account team or Anthropic support.